**Before and after: moving federation IDs out of Python code**

This refactoring concerns a service that reaches the Claude API through Workload Identity Federation (WIF) with the Anthropic Python SDK. The first version spells out its credentials:

```python
from anthropic import Anthropic, WorkloadIdentityCredentials, IdentityTokenFile

client = Anthropic(
    credentials=WorkloadIdentityCredentials(
        identity_token_provider=IdentityTokenFile(
            "/var/run/secrets/anthropic.com/token"
        ),
        federation_rule_id="fdrl_...",
        organization_id="00000000-0000-0000-0000-000000000000",
        service_account_id="svac_...",
        workspace_id="wrkspc_...",
    ),
)
```

`IdentityTokenFile` points at the JWT that the identity provider issued to the workload. The rule ID, service account ID and organization ID travel in every token exchange, and the workspace ID joins them when the federation rule covers more than one workspace. With these values in code, staging and production need different code.

The second version takes no arguments, which is the recommended pattern for production:

```python
from anthropic import Anthropic

client = Anthropic()

message = client.messages.create(
    model="claude-opus-5-6",
    max_tokens=1024,
    messages=[{"role": "user", "content": "List three rivers in Peru."}],
)
print(next(block.text for block in message.content if block.type == "text"))
```

The SDK now resolves credentials from environment variables or the active profile. One container image ships everywhere, and each environment injects `ANTHROPIC_FEDERATION_RULE_ID`, `ANTHROPIC_ORGANIZATION_ID`, `ANTHROPIC_SERVICE_ACCOUNT_ID`, `ANTHROPIC_WORKSPACE_ID` and `ANTHROPIC_IDENTITY_TOKEN_FILE`.

Neither version contains an API key or any refresh logic. In both, the SDK exchanges the JWT for an Anthropic access token, attaches that token to each request, and repeats the exchange before expiry. Handwritten HTTP exchange requests, whose responses follow RFC 6749 §5.1, are for debugging or for languages without SDK support.